Twenty proposed edits sit in front of a commercial counsel at a shipping-software firm, and tomorrow's negotiation call is short. He has to choose what to raise first, what to bargain with, and what he may not give up alone.

The `/review-contract` skill in the Legal plugin of Anthropic's knowledge-work-plugins repository states its strategy in three sentences: "Lead with Tier 1 items. Trade Tier 3 concessions to secure Tier 2 wins. Never concede on Tier 1 without escalation." The tiers come from its Negotiation Priority Framework. Tier 1 Must-Haves are deal breakers the organization cannot proceed without resolving, such as uncapped liability. Tier 2 Should-Haves materially affect risk but have negotiation room, such as termination flexibility. Tier 3 Nice-to-Haves can be conceded strategically, such as notice period preferences. He could therefore offer a notice period in exchange for termination flexibility. Qualified legal professionals should review the analysis, which is not legal advice.